Tobias teaches a weekend programming course. His school's IT group tells him that students will reach Claude through Foundry, and he goes looking for a Python library to put in the course materials. The classroom machines were imaged with version 0.73.0 of the Anthropic Python SDK, and he sees nothing about that platform in it, so he starts sketching HTTP calls by hand.

He can drop that sketch. The Anthropic Python SDK (anthropics/anthropic-sdk-python) added the Foundry SDK in version 0.74.0, released on 2025-11-18. The 0.73.0 release on the classroom machines came out four days earlier, on 2025-11-14, and so predates it. Tobias should ask IT to update the image to at least version 0.74.0 before the course begins.